Moving a tool-calling application from Microsoft Foundry to Amazon Bedrock, or from the Claude API to Claude Platform on AWS, does not cost it the ability to receive several tool calls in one Claude response. The same holds for Amazon Bedrock (bedrock-runtime) and for both Google Cloud offerings, Claude Models on Google Cloud (Anthropic managed) and Claude Models on Google Cloud (Google managed). On each of these platforms, requests made through the Messages API have the feature for all models with the status Available. The feature's name is parallel tool use.